Claude Code on the web (now called cloud sessions) handles Git interactions through a secure proxy service. According to Anthropic, the proxy ensures that Claude can only access authorized repositories. The company says that this helps keep a user's code and credentials protected throughout the entire workflow. Anthropic described the proxy in its October 20, 2025 announcement of the feature.